A climate modeler on an Enterprise plan corrects an equation in a `.tex` report that Claude made with Claude Science on his lab's server. He selected **Edit**, fixed the line and selected **Done**, yet the PDF still shows the old equation.

His edit was saved. On Enterprise plans, or when a `.tex` file opens with an **Edit** button, selecting **Done** normally has Claude save the file and compile a new PDF. The exception is a file that Claude made on your own compute, as happened here. For such a file, **Done** saves the changes without compiling them.

To get typeset pages with the corrected equation, he asks Claude in the chat for a new PDF.